**Typefully: intended audience**

Typefully, a social media scheduler available through Claude's marketplace, names three groups that it is meant for. Its listing calls the product "Purpose-built for founders building an audience, creators trying to post consistently, and marketers running brand accounts." Each group is paired with an activity: audience building for founders, consistent posting for creators, and brand account work for marketers.